The "Location" field in Claude's Active sessions list gives a geographic location for each device or browser that is logged in to the account. Claude bases this value on the session's IP address, and the result is approximate rather than exact. The list is under Settings > Account and is titled "Where you're logged in" in the updated Settings layout.